**Public clients and token lifetime in MCP authorization**

A public client is an OAuth client with no secret, and many Model Context Protocol (MCP) clients are of this kind. An authorization server used for MCP must accept them, and its metadata should list `none` among the token endpoint authentication methods:

```json
"token_endpoint_auth_methods_supported": ["none"]
```

The authorization server must also rotate refresh tokens for public clients. Access tokens should be short-lived, because a stolen token keeps working until it expires.